**Q: If our software invention gets a 🔴 on § 101 from `/ip-legal:invention-intake`, we should just drop it everywhere, shouldn't we?**

Not on that basis alone if you plan to file in Europe, Japan or China. The skill, from Anthropic's claude-for-legal ip-legal plugin, notes that § 101 is a US standard. It describes the EPO's "technical effect" test (Art. 52 EPC) as materially more permissive for software and AI inventions than US § 101 post-*Alice*, and says JPO and CNIPA also apply different standards. An invention that screens 🔴 under *Alice* may be eligible at those offices. When the practice profile, the plugin's record of your company's IP setup, includes non-US jurisdictions, Claude is told to warn: "Don't decline based on US §101 alone if you have EP/JP/CN filing plans."